MCP servers configured in Claude Code can't be attached to cloud routines. Before version 2.1.251, a user who ran into this limit saw nothing more than the words "No MCP connectors". That release replaced the bare message with an explanation of the restriction, and the command that now provides it is `/schedule`.